The CONTRIBUTING.md file of anthropics/launch-your-agent, a GitHub repository from Anthropic, describes the project as a "lightweight-track reference release". The repository holds a Claude Code skill that helps a technical founder build an agent on Claude Managed Agents. According to the file, the release is not maintained and is not accepting external contributions. It names both kinds of contribution that are excluded: issues and pull requests.